**Could Anthropic's example async loop run forever on a hung job?**

*Worried about a job that never returns after Claude ends its turn. Python, Messages API.*

It has a cutoff for that. If Claude ends its turn while a call is running, the example loop waits up to 30 minutes for a running call to finish. If none does, the loop ends.

There are two other ways that a response ends the loop. One is Claude ending its turn with no call running. The other is a response that stops for another reason, such as `max_tokens`, and the loop leaves that response out of `messages`. For your own loop, set the waiting limit longer than your slowest tool takes.